# Questions and answers: hooks that don't wait

Two JavaScript patterns in Claude Code mods start work and then return `next(e)` at once.

**Why does the polling hook return before any result exists?**

```javascript
on('session.start', async ($, e, next) => {
  $.clock.every(60_000, async () => {
    const status = await $.process.run(['gh', 'pr', 'checks', '--json', 'state'])
    $.ui.status('checks: ' + summarize(status.stdout))
  })
  return next(e)
})
```

Returning early lets the session start right away. The first summary of the pull request's checks, produced by the mod's own `summarize` function, shows under the prompt one minute later.

**Does each tick start a turn, and does an error end the polling?**

Neither happens. The callback belongs to no event, so it keeps running between turns and starts none. If it throws, the error lands in the debug log and the next interval runs the callback again.

**Why doesn't the end-of-turn hook await its notification?**

```javascript
on('turn.complete', ($, e, next) => {
  const fallBack = () => $.ui.toast('Turn finished')
  if (e.agentId === undefined && !e.isAborted) {
    $.ui.notify('Turn finished').then(sent => {
      if (!(sent.isSent && sent.channel !== 'terminal_bell')) fallBack()
    }, fallBack)
  }
  return next(e)
})
```

The user's `Notification` hooks run first and may be slow. The condition limits the alert to uninterrupted turns of the main conversation.

**When does the toast appear instead?**

It appears after a rejected call, after a bell-only `terminal_bell` notification, and whenever the answer is `{ isSent: false, reason }`. The reason is `disabled` when `preferredNotifChannel` is `notifications_disabled`, `no-channel` when it's `auto` and the terminal has no notification Claude Code can send, and `refused` when another mod's `ui.notify` hook answered without sending. `no-surface` covers terminal-less sessions (a `-p` run, the Agent SDK, the desktop app, the VS Code extension, a cloud session), plus calls made before the session starts or while Claude Code is exiting.